Developers' own Azure credentials and Microsoft Foundry keys can stop signing model requests in the terminal after an update, so administrators should have in-app sign-in to the cloud provider prepared first. The change affects organizations that manage the Foundry configuration of Claude Desktop on 3P from the Enterprise Admin Console and whose developers sign in to the organization from Claude Code. In that setup Claude Code performs the Entra ID sign-in itself, unless `inferenceFoundryAuthFlow` is `broker` and the administrator has not allowed browser sign-in. The behavior applies from Claude Code 2.1.345 onward.